A data engineer is registering two new public files for her team's claims checks. One has tidy column names in its first row. The other has a messy header, and she is tempted to keep adding parser settings until it loads.

In the fraud-detection skill of Anthropic's `anthropics/healthcare` repository, each new reference source is appended as a `SOURCES` entry in `fetch-reference.js`. The entry has `name`, `url` or `title`, `out`, `note`, and an ingest spec of this shape, where `?` marks optional fields:

```
ingest:{table, glob, opts?, select?}
```

Her tidy file needs only `{table, glob}`. For the messy one, REFERENCE-DATA.md prefers a `preprocess` hook that emits a clean CSV over piling on `read_csv` options. She therefore writes the hook to clean up the file first instead of stacking more `opts` onto the entry.